An agent, an environment and a cron schedule aren't enough to define a deployment in Claude Managed Agents (beta), because the session created at each firing also has to be told what to do. The platform therefore requires at least one starting event. It can be a `user.message`, or it can be a `user.define_outcome`, which is paired with a rubric for a run that produces a deliverable. Whichever type is chosen belongs in the deployment's `initial_events`, a field for which an empty list is not allowed.